**Q: I want to use real production traffic as test inputs for my Claude app's eval. Can I export it now and sort out cleanup during code review?**

Reverse the order. When eval inputs (the example cases your app is run against and graded on) come from production traffic, the questions about data retention and PII, meaning personally identifiable information, are mandatory, and the time to settle them is before any data is pulled. Waiting until the input file has been committed is too late, since the data has already been extracted and stored by then. Raise both questions with the person responsible for the app, get answers, and only afterwards run the export that builds your input set.